**`subject_claim` and `groups_claim` for Microsoft Entra ID**

`subject_claim` and `groups_claim` are the issuer entry settings that address the two ways Microsoft Entra ID differs from other identity providers used with a self-hosted Claude Managed Agents server.

```yaml
subject_claim: oid
groups_claim: roles
```

The first line is needed because Entra ID gives one person a different `sub` in each client application, and the default would record that person as several creators. The second line is for setups that assign app roles to people in Entra ID: the server then reads those app roles in place of groups.